**An unavailable token endpoint versus a refused grant**

When the token endpoint is unavailable as a Claude Managed Agents session connects to an MCP server, the `session.error` event carries the type `mcp_connection_failed_error`. A refusal is reported differently: whether the signed grant or the access token was turned down, the type is `mcp_authentication_failed_error`. Both apply at connection time to sessions using workload authorization grants, the beta feature that lets an agent act under its own identity.